PKCE and pushed authorization requests (PAR) are both required in Claude Platform OAuth (beta), but the two requirements have different reach. PKCE, from RFC 7636, must be used with `S256` on every authorization request. PAR, from RFC 9126, is required for Linked billing, where a customer links its Claude organization so that your app's requests can bill it. In PAR, your back end sends the authorization parameters to `auth.claude.com` and receives a `request_uri` for the browser redirect.